**The server blocked one of my agent's tool calls under the `auto` policy in Claude Managed Agents. I tried to override it with `user.tool_confirmation` and got a 400. What's going on?**

A call that the server denies never enters the confirmation flow, so there is nothing to confirm, and sending a confirmation for it returns a 400. You can recognize these calls by `evaluated_permission === 'deny'` on the tool-use event, with `evaluation.evaluated_permission.reason_code` set to `'high_risk'` or `'indeterminate'`. The agent receives an error tool result and the session keeps running without waiting for you. Restrict your confirmations to events where `evaluated_permission === 'ask'`, and don't use the reason code as the trigger, since `'indeterminate'` can accompany a denial.